**Batch ended, so everything worked?**

*I treat `processingStatus === 'ended'` as success and read the message off every entry in my Claude PHP batch. Anything wrong with that?*

Yes: each entry carries its own outcome, and you need to look at it first. In the Claude PHP SDK's Message Batches API, `$entry->result->type` holds one of four strings: `'succeeded'`, `'errored'`, `'canceled'` or `'expired'`. For a `'succeeded'` entry, the response is at `$entry->result->message`.

```php
$notSucceeded = [];
foreach ($client->messages->batches->resultsStream($batch->id) as $entry) {
    if ($entry->result->type === 'succeeded') {
        echo $entry->result->message->stopReason, "\n";
    } else {
        $notSucceeded[$entry->customID] = $entry->result->type;
    }
}
```

Note the spelling `'canceled'`, with one `l`, if you compare against it. The `$notSucceeded` array records which requests ended another way and how.